Spending analysis, period comparison, forecasting, cash flow and a daily summary are the subjects named by five tools in a Claude plugin for personal finances. For spending there are `insights__analyze_spending`, `insights__compare_spending_periods` and `insights__forecast_spending`. Cash flow has `insights__get_cash_flow`, and the daily summary has `insights__get_daily_financial_summary`. These five are the insights group of the Era Context plugin in the Claude marketplace.